**Q: I've installed the Zoom plugin for Claude and want to read up on logging in to the Zoom API. Where does the plugin cover that, and what's included?**

The Zoom plugin, found at `partner-built/zoom-plugin` in Anthropic's `knowledge-work-plugins` GitHub repository, keeps this material among the references of its `rest-api` skill. The file is `skills/rest-api/references/authentication.md`, titled "Authentication Guide".

Three Zoom API authentication methods are covered there. User OAuth 2.0 lets an app act on behalf of users, Server-to-Server OAuth serves backend automation, and JWT is the legacy method, which the guide marks as deprecated. For both OAuth methods, the guide shows app setup in the Zoom App Marketplace, the token requests and sample responses.